**Memo to a new teammate: status facts to know before you write vault code**

Welcome aboard. Our agents sign in to third-party services through vaults, the Claude Managed Agents feature that lets us register an end user's credentials once and reference them by ID when a session is created. Before you open the code, here is where the feature stands.

Start with maturity. No model has vaults outside of beta, and requests need the beta header `managed-agents-2026-04-01`. A beta header is the way the platform gives access to experimental features and new model capabilities before they join the standard API.

Next, where it runs. You reach vaults through the Managed Agents API, and that API is offered in beta, for all models, in three places:

- the Claude API
- Claude Platform on AWS
- Claude Models on Google Cloud (Anthropic managed)

Then there is data handling, which people sometimes ask engineers about directly. Two statuses matter.

*HIPAA:* not eligible. That applies to every Managed Agents sub-feature, and vaults are one of them.

*Zero data retention (ZDR):* not eligible either, apart from a single case, which is self-hosted Managed Agents under Legacy ZDR.

Those two statuses are attached to specific endpoints: `/v1/agents`, `/v1/sessions` and `/v1/environments`. If somebody asks whether calls to `/v1/sessions` qualify for ZDR, the answer is no unless the deployment is that self-hosted Legacy ZDR case. If they ask the same about HIPAA, the answer is no for all three endpoints, with no exception stated.